**PHI in structured outputs requests**

Protected health information (PHI) must not be included in the JSON schema definitions sent with Claude's structured outputs, even though the feature is HIPAA eligible. The rule covers property names, `enum` values, `const` values, and `pattern` regular expressions. The API compiles schemas into grammars and caches them separately from message content, without the same PHI protections. PHI should appear only in prompts and responses, where HIPAA safeguards protect it.